**Q: How do I get Claude Code's own system prompt when calling `query` from TypeScript?**

Ask for it by name. Since v0.1.0 the Claude Agent SDK defaults to a minimal system prompt, so Claude Code's prompt has to be requested as a preset. Set the `systemPrompt` option to an object whose `type` is `"preset"` and whose `preset` is `"claude_code"`:

```typescript
import { query } from "@anthropic-ai/claude-agent-sdk";

const presetResult = query({
  prompt: "Hello",
  options: {
    systemPrompt: { type: "preset", preset: "claude_code" }
  }
});
```

This restores what the Claude Code SDK did by default in v0.0.x.